The bar-prep-questions skill in Anthropic's claude-for-legal law-student plugin changes its output for a student sitting the NextGen Bar Exam. Claude is told to generate NextGen-style questions rather than classic MBE (Multistate Bar Examination) questions, and to say that it is doing so. NextGen style means integrated foundational concepts across subjects, with some shorter scenarios that use selected-response answers. The subject universe is the student's NCBE-listed subject outline, and the student is referred to released NextGen sample questions on the NCBE site for the current authoritative format.